"Format this as a bulleted list" is an ad-hoc instruction, and "Analyze this data and identify trends" supplies immediate context. "Make that tone more professional" refines a reply mid-conversation, while "Summarize this article" is a one-off request. Anthropic's March 5, 2026 guide "Skills explained," which compares Claude's agentic building blocks, assigns all four kinds of request to the same tool: prompts, meaning natural-language instructions typed to Claude within a conversation.